Microsoft Purview parent labels have no GUID inside a file; a document carries only its sublabel's GUID. In the Claude Office add-in's `access_policies`, blocking a whole parent group therefore means listing the GUID of each sublabel. To also catch sublabels added later, where the file carries the label's name, an admin can add a prefix match on the display name, which Office writes as `"Parent - Sublabel"`:

```json
{ "type": "mip_label_name", "startsWith": "Confidential - " }
```

The ` - ` separator belongs in the prefix so that a sibling label such as *Confidentiality Waiver* doesn't match as well.